An organization that wants Claude Code's auto mode classifier to recognize its own repos, cloud buckets, and internal domains has to name them, because the classifier regards every unlisted destination as a possible target for exfiltration. Auto mode is the Claude Code mode in which that classifier reviews tool calls in place of routine permission prompts. The setting that draws the line between trusted and external is `autoMode.environment`, and most organizations need to set no other `autoMode` field.